A data engineer who works in Claude Code every day has just inherited a project built on ClickHouse. She wants Claude to have ClickHouse-specific guidance available, and she would rather install one package than gather the pieces separately. The Claude plugin marketplace lists an answer at claude.com/marketplace/plugins/clickhouse: the ClickHouse plugin. It is a plugin for Claude Code, and its listing names three things that it bundles. First come skills, which carry ClickHouse best practices. Rules are the second part, and MCP is the third. The listing also describes the plugin as connecting Claude to ClickHouse Cloud databases. For this engineer, that means a single Claude Code plugin provides the best-practice skills, the rules and MCP together.